**Decision guide: how many user profiles does a customer need for Linked billing?**

In Linked billing, a beta feature of the Claude API, a user profile is a record in your own Claude organization that represents a customer, and it gets connected to the customer's Claude organization so that the customer pays for requests. The number of profiles depends on how the customer is organized on Claude's side.

Your customer selects the organization while approving your OAuth app. You don't pick it, so ask the customer how their teams use Claude organizations, then match the answer below.

| What the customer says | Profiles to use |
| --- | --- |
| Several teams work in one shared Claude organization | One profile that covers all of the teams |
| Every team has a Claude organization of its own | One profile per organization |

Both rows follow from a rule that holds within each app: an organization links to no more than one of your profiles, and a profile links to no more than one organization. Suppose that a customer's sales and support teams share an organization and you made a profile for each team. The sales profile links first. When someone approves for the support profile and selects the same organization, the approval is refused with `user_profile_already_linked`.

**New profile or existing one?** An existing profile works unless it's archived. Linking leaves its ID and its usage history as they were.

**When to decide?** Fix the mapping of profiles to organizations before you link your first customer.